An organization that has Legacy ZDR reacts more broadly when its admin accepts the zero data retention (ZDR) terms during Amazon Bedrock setup. If that organization also serves end customers (your company's customers) on Claude Platform, acceptance turns on ZDR there as well, in every workspace without 30-day retention. Only eligible end customers should get ZDR, so separate the Claude Platform traffic before anyone accepts the terms for the Bedrock account.